# Decision guide: admin deployment or self-install for Claude for Outlook

Claude for Outlook, the add-in that brings Claude into an Outlook inbox and calendar, can reach people in two ways. It is generally available on Pro, Max, Team, and Enterprise plans.

**Choose admin deployment when one person should handle the rollout.** An organization admin opens the Microsoft 365 Admin Center (https://admin.microsoft.com), goes to Settings and then Integrated apps, finds "Claude for Outlook" in Microsoft AppSource, and assigns it to everyone or to chosen people. Granting Microsoft Graph admin consent afterward spares users from individual prompts.

**Check how the admin role is assigned first.** Some organizations manage admin roles with Microsoft Entra Privileged Identity Management (PIM). The Integrated apps page does not recognize a role activated through PIM, so the deployment fails. Microsoft lists this as a known issue under tracking ID 11126536. The way around it is an admin account with the required role assigned as permanently active, not PIM-eligible.

**Choose self-install when that account is not at hand.** The PIM problem affects deployment from the Integrated apps page, and individual users can still install the add-in themselves. For that, each person needs the My Marketplace Apps user role in Exchange Online. Microsoft turns the role on for everyone by default, so the question to ask is whether your organization took it away. Features that look beyond the open email also need a one-time approval to read the mailbox, which in some organizations only an administrator can give.

**Plan for removal requests.** A user who looks for a way to remove the add-in and finds none has an add-in that the administrator manages. That user has to ask the administrator to remove it.